# Design note: the execution layer for Claude computer use

With the `computer_toolset_20260801` toolset on the Claude API, Claude requests desktop actions and the application carries them out. This note assigns four jobs to the layer between Claude's requests and the real screen. The code is Python.

**Image sizing and coordinate mapping.** The toolset does not shrink images. A screenshot or zoom image above the model's image limits is rejected, so the layer resizes before it returns an image. Claude then answers in the pixel space of the screenshot that it received, and the layer scales each coordinate by screen size over screenshot size. Skipping this step shows up as clicks that are all offset in one direction. On macOS Retina displays the mapping must include the 2x device pixel ratio.

**Validation.** Each requested action is checked for safety and validity before it runs. A bounds check is one example:

```python
display_width, display_height = 1024, 768


def validate_action(action_type, params):
    if action_type == "left_click" and "coordinate" in params:
        x, y = params["coordinate"]
        if not (0 <= x < display_width and 0 <= y < display_height):
            return False, "Coordinates out of bounds"
    return True, None
```

**Pacing.** Some applications need time to respond, so a short pause follows the action. Here `click_at` is the application's own click function.

```python
import time


def click_and_wait(x, y, wait_time=0.5):
    click_at(x, y)
    time.sleep(wait_time)  # Allow UI to update
```

**Logging.** The type, parameters and result of every action are recorded for troubleshooting:

```python
import logging


def log_action(action_type, params, result):
    logging.info(f"Action: {action_type}, Params: {params}, Result: {result}")
```